**Getting stable per-user cost numbers**

Stable results from the legacy Get Per-User Cost endpoint for Claude Enterprise depend on where the requested range ends. A range that extends past the export serving the response includes a stretch of incomplete data. The fix is to cap the `ending_at` query parameter of `GET /v1/organizations/analytics/user_cost_report` at the export's timestamp or before it. Read that timestamp from the response's top-level `data_refreshed_at` field.